**I'm new to the organization side of the Claude API, and I'm trying to work out what a given RBAC role actually lets people do. Is there a call that tells me that?**

There is: List RBAC Role Permissions, one of the Claude API's organization endpoints. It lists the permissions that an RBAC Role grants. The path is the role's own path with `/permissions` appended:

```
GET /v1/organizations/rbac_roles/{rbac_role_id}/permissions
```

Replace `{rbac_role_id}` with the ID of the role you want to inspect. Dropping the `/permissions` suffix gives a different endpoint, Get RBAC Role, which retrieves the role by its ID.